# Hooks and mods in Claude Code 2.1.292 to 2.1.294

Claude Code, Anthropic's agentic coding tool for the terminal, can be extended with hooks, which run on events in a session, and with mods, which hook events and call functions such as `$.model.complete` and `$.tool.register`. Three consecutive releases changed both.

**What hooks say to Claude.** From 2.1.292, any `<system-reminder>` tags written in a hook's output were escaped before reaching Claude. Version 2.1.294 dealt with `prompt` hooks on the Stop and SubagentStop events. When such a hook is written as an instruction, for example "Carry on if the build is broken", the release improved how it is judged, so that Claude is less likely to stop early.

**What mods gained in 2.1.292.** There were three additions:

- `prompt.autocomplete`, an event that a mod hooks to put its own rows in the prompt box's autocomplete list.
- Prompt caching in `$.model.complete`. Both `prompt` and `system` take blocks of text, and `cache: true` on a block caches the request up to that block.
- Workflow agents in the `agent.spawn` hook, with their run and index, so a mod can refuse them.

**What 2.1.293 added.** `$.tool.register` accepted `isDeferred`. Setting it to `false` lists the tool's schema in the prompt from the start instead of leaving it behind tool search. The same release put `agentType` in the `subagentStatusLine` payload, which lets a script tell custom subagent types apart.

**Testing.** Version 2.1.292 also tightened `claude plugin test`. A failed `expect` inside a hook that the test registered, or a stub answer that the engine refuses, began to fail the test, where it had previously passed silently.